No purchase, booking, or reservation that Claude arranges goes through until the person has been asked. If Claude starts building an Instacart cart for a dinner, for example, it checks in before buying. This confirmation step applies to Claude's connected apps, the services a person links to Claude: wherever such an app has a flow for booking or purchasing, the details are put to the person for confirmation ahead of finalizing, and Claude never carries out the transaction independently.